A fifth-grade teacher in Ohio has heard colleagues talk about using AI for planning. She has no budget for a subscription, and she wants help that fits her state's standards. Anthropic's offering for her situation is Claude for Teachers, which gives US K-12 educators and districts free access to premium Claude features. Those features include teaching skills and a connection to evidence-based curricula aligned to state standards. There are two ways in. An individual verified teacher can get a free account, or a school or district leader can bring Claude for Teachers into one workspace with enterprise-level features like role-based access controls and single sign-on, also at no cost. Signing up by June 30, 2027 gives a full year of free access, and extra usage limits apply.